**Q: In the Console I can look at a Managed Agents dream's result from the dream's detail page or from Memory Stores. Those are two doors to the same view, aren't they?**

A: No, they give different comparisons. A dream in Claude Managed Agents is a batch job that reads a memory store and past transcripts and writes a new memory store. Following the link in the dream detail shows the changes that dream made, as a snapshotted comparison. The **Memory Stores** page lets you compare different output memory stores against one another, and that comparison is live. Anthropic's "Agents that remember" workshop (Code with Claude 2026) lists both as Console ways to inspect a dream's output. The first tells you what one dream changed, and the second sets the output stores side by side.